`&idp_hint=claude` is added by hand when testing connector sign-up with Claude, a beta feature of Claude Platform. The parameter asks your server to sign the person in with Claude and skip your login form. Add your test server to Claude as a custom connector and connect it. Once the browser reaches your authorization endpoint, append the parameter and load the URL again. For an endpoint that redirects at once, copy its URL from the browser's network panel. Click the button on your **Continue with Claude** page if you have one.